CrowdStrike Falcon Fusion, the Claude marketplace plugin for authoring, deploying and executing Falcon Fusion workflows, comes with 25 example workflows. They are drawn from CrowdStrike's Content Library and serve as reference implementations. The plugin's listing describes these examples as "production-grade."